**The 30-day window after the last dose and its exceptions**

Thirty days after the last dose is the point at which a drug study stops collecting adverse events, but several cases reach past it. Serious adverse events stay under collection if they are related to the study intervention. A late-onset event that a participant brings to the site is still reported as an adverse event when it is potentially related. Biologics and long-acting agents may call for an extended period, and devices may use 90 days, 6 months or the final visit, according to device type and potential late effects. These rules come from Step 4 of Anthropic's clinical trial protocol skill.